A single practice-wide default for demand letters tends to mis-calibrate the specific letter, according to Anthropic's litigation-legal plugin (claude-for-legal repository), because the right choices turn on the relationship, the amount at stake and whether litigation is likely. For that reason a letter's tone, time limits, marking and signer are decided matter by matter, when `/litigation-legal:demand-intake` or `/litigation-legal:demand-draft` asks for them. The plugin's setup skill, `/cold-start-interview`, marks demand posture as "not asked here".